The `/mcp` menu in Claude Code starts the OAuth sign-in for a remote Model Context Protocol (MCP) server, and there are manual fallbacks for two browser problems. If the browser doesn't open automatically, copy the provided URL and open it yourself. If the redirect fails with a connection error after you authenticate, copy the full callback URL from the browser's address bar and paste it into the URL prompt that appears in Claude Code.